Posts in a student study-group app wait in a queue until a contracted reviewer reads them. The reviewers catch sarcasm and veiled insults well, but answers arrive hours late, and launching in a new country means recruiting again. An earlier word-counting filter was fast and often wrong.

Both approaches have known limits. Human moderation systems excel at understanding semantic meaning, yet they cost even more than traditional machine learning (ML) methods, need time to review content, and require hiring a workforce fluent in each supported language. Traditional ML approaches such as bag-of-words models or simple pattern matching often have difficulty capturing tone, intent and context. Claude covers both needs by combining semantic understanding with the ability to deliver moderation decisions quickly. The app's developer describes the moderation requirements and unsafe categories in a prompt, then has Claude assess each post against them.